Before an agent loop executes a streamed tool call from Claude Sonnet 5.6 or returns it in the next request, it should confirm that the call was completed. This applies when the request uses strict tool use or structured outputs, where a stream with an unfinished call can close on an `error` event. The test is whether the call received a `content_block_stop` event. If it didn't, drop the call without running or resending it.